A project manager at a design agency has to sign off on a new Zoom Team Chat bot and asks how she can tell that Zoom's messages are reaching the bot's server. Those messages are webhooks, HTTP POST requests that Zoom sends to the Bot Endpoint URL when events occur. The Team Chat webhook guide in the Zoom plugin for Claude lists four success indicators:

1. Zoom successfully validates the endpoint URL.
2. `bot_installed` fires when the bot is added.
3. `bot_notification` fires when a slash command is used.
4. Button clicks trigger `interactive_message_actions`.

Each sign follows from an action that she can watch. The developer saves the URL in Zoom Marketplace, which makes Zoom send its validation request. He then adds the bot to the account, types a slash command and clicks a button in a chatbot message, checking for the matching event each time.